To stop Claude's reviews on a single GitHub pull request in a repository where each push triggers Code Review, turn that pull request into a draft. A review then starts when you mark it ready for review again. The draft step is needed because, under the **After every push** setting, reviews continue on pushes even after someone comments the unsubscribe command, `@claude review stop`.